**The scope of a Gate 3 yes in rfq-to-quote**

A Gate 3 yes, in the `rfq-to-quote` skill of the Claude for Manufacturing plugin, is an estimator's confirmation of what Claude displayed and nothing wider. It covers that model, those tolerances as read, those datums and that operation list. Three things fall outside it: a later revision of the drawing, any hour (hours are derived afterwards), and any cost-down idea.